A workload that needs the access a workspace API key would give it on the Claude API gets exactly that from `workspace:developer`, the default for tokens minted through Workload Identity Federation. Rules made inside some product flows have a fixed value instead, such as `workspace:manage_tunnels` for those created by the MCP tunnels create-tunnel modal. The setting that holds either value is the federation rule's OAuth `scope`.